**Q: Two agents, two different `400` messages from self-hosted Claude Managed Agents. One ends in `web_search is turned off`, and the other names a domain. Same problem?**

They have different causes.

An ending such as `web_search is turned off` tells you that web tools are off on your server. Turn on web tools there or, if the agent can work without the tool, put this in the agent's entry for that tool:

```json
"enabled": false
```

A message that names a domain that isn't allowed means the agent goes beyond your server's limits on what agents can read. A message that names a maximum content size has that same cause. Update the agent so that it stays inside those limits. Until each agent agrees with the server's `web_tools` settings, saving it or starting a session with it keeps returning `400`.